**Running out of fresh cases**

Oliver, a sales representative preparing for consulting interviews, has worked through his small folder of cases twice. Nearly all of them concern falling profits, and he remembers the answers.

Claude can generate practice cases of different types, including profitability, market entry, growth strategy, and pricing cases. The variety improves learning because it exposes the learner to different patterns and frameworks.

Oliver names the type he lacks when he asks, for example: "Generate a market entry case for me to practice." In later sessions he requests a pricing case, then a growth strategy case. For each one, he does the analysis, writes a recommendation, and shares it with Claude for feedback on his numbers and logic.